Could one session read the memory files of another running on the same disk? With self-hosted sandboxes in Claude Managed Agents, the answer depends on permissions the operator sets, because isolating sessions that share a filesystem is the operator's responsibility. Anthropic's part is hosting the memory stores and keeping their version history. Everything downloaded for a running session counts as yours while that session lasts. Those local files are the working copy, located under `/mnt/memory/`.